How seriously should a company take a demand letter? One approach asks six things: do the alleged facts fit what the company knows, do the cited provisions apply, what story would the sender tell in court, what defenses are likely, is the amount demanded proportionate to a likely award, and is the sender credibly ready and able to sue or a repeat-litigant adversary. The result is explicitly not a legal opinion, only a structured read. This is the merit assessment, Step 3 of `/demand-received` in the claude-for-legal litigation-legal plugin.